**Who is L'Oréal, and why does it show up as a Claude customer?**

L'Oréal is the subject of a Claude Platform customer case study about conversational analytics, meaning data questions asked in natural language. The case study describes it as the world's largest cosmetics and beauty company. It operates in over 150 countries and holds a portfolio of 37+ international brands covering skincare, haircare, makeup and fragrance. The company is positioning itself as a Beauty Tech leader, which in its case means combining cutting-edge research and innovation with AI, data and digital capabilities. The case study lists L'Oréal as a large company in Europe, in the ecommerce industry, using the Claude Platform.